**Is there one memory tool command for listing folders and another for reading files? And how would Claude ask for just the top of a file?**

A single command, `view`, covers both in Claude's memory tool, and its `path` field points at either a directory or a file. For part of a text file, Claude adds the optional `view_range`:

```json
{
  "command": "view",
  "path": "/memories/notes.txt",
  "view_range": [1, 10]
}
```

The pair is `[start_line, end_line]`, so this request covers lines 1 through 10. When the second value is `-1`, as in `[25, -1]`, your handler returns everything from the starting line to the end of the file. The range applies to text-file views only.